`results.jsonl` holds per-case scores, perf (performance) metrics and tags for one variant of an eval built with `/claude-api build-eval` for a Claude app. Without it, the report builder has no data for that variant. Its companion, `traces/<id>_rep<k>.json`, holds the transcript of a case. If the trace is missing, the report offers no click-through to the conversation, and the app's behaviour can't be audited.